The `memory_id` argument narrows a memory version listing to a single memory in a Claude Managed Agents memory store. Memory stores are in public beta, and a memory is one text file with a `mem_...` ID. Iterating over the Python SDK result visits that file's immutable snapshots from newest to oldest, and each one exposes its `memver_...` ID and the operation behind it:

```python
for v in client.beta.memory_stores.memory_versions.list(store.id, memory_id=mem.id):
    print(f"{v.id}: {v.operation}")
```